**Q: My Claude Sonnet 5.5 agent at `max` effort keeps re-checking work it has already completed, and I never asked for a review. Is there a fix short of lowering effort?**

There's a prompt for this. At the `xhigh` and `max` effort levels, Claude Sonnet 5.5 can start its own rounds of review once it finishes a task, and those rounds take extra time and tokens.

Open the Prompting Claude Sonnet 5.5 guide and find the heading "Thoroughness at `xhigh` and `max` effort". Copy the prompt given there into your system prompt. Its purpose is to keep that work on the task itself, and it applies whether you run Sonnet 5.5 at `max` or at `xhigh`.